**Getting the same connection ID back**

A second approval can restore what a dropped code exchange response took from you, namely the existing connection ID along with a fresh access token. In Linked billing (Claude Platform OAuth, beta), this works for an already linked customer only when your request used the `billing:attribution` scope alone and the customer approves that same scope again. If you had also asked for a refresh token through `offline_access`, follow the procedure for linking a customer again, which unlinks the customer before they link once more.